The review from the "What If the Detective Built This" plugin, listed in the Claude marketplace by Lex, covers three points beyond the evidence itself, according to the listing. It looks for plain means that the user can inspect and undo instead of a black box. It includes one small prepared check for each known threat. It also has the standing rules held even under a deadline.